A young student working below proficiency level might struggle with a text because decoding and fluency are weak, or because comprehension and vocabulary are weak, and each problem calls for its own response. For that reason, when Claude tiers a K–5 English language arts lesson with Anthropic's `k12-lesson-differentiation` skill, it is told to work out which barrier is more likely before it chooses scaffolds. This step, restricted to grades K–5, appears in the skill's `references/ela.md` file as rule R3.5, the foundational literacy prerequisite check.